A stored MCP response is looked up by its method and result-affecting parameters, so a result shaped by inputs outside that cache key cannot safely be reused. One case in the 2026-07-28 Model Context Protocol specification fits this description: a request retried as part of a multi round-trip exchange. Clients MUST NOT put the result of such a retry in their cache, and they can recognize these retries because the request carries `inputResponses` or `requestState`.